After a celebrity mentions it on air, a houseplant-diagnosis app sees its traffic jump within minutes. The Claude API starts returning 429 errors, yet the app's graphs sit well below its input tokens per minute (ITPM) and output tokens per minute (OTPM) limits.

A ramp limit is the likely cause. It caps how fast an organization's token usage on a model can grow, so a sharp increase can produce a 429 while usage is under both rate limits. A burst of requests within a few seconds can count as a sharp increase, and ramp limits can apply to any model.

On the Messages API, confirm it by checking that `error.details.error_code` is `ramp_limit_exceeded`. Then wait at least the `retry-after` seconds, hold traffic where requests succeed, and grow gradually.